A create that goes through on the second try tells you something about the first one. When a request for a new plugin in Claude Platform's Plugins API fails unclearly and the repeat succeeds, the original attempt almost certainly saved nothing, so the successful response is the one to use. The inference rests on names: normally no more than one plugin in a marketplace carries a particular name. This is why resending is the prescribed check for Create a plugin.